**Remove role (Claude Tag Cloud roles table)**

**Remove**, in a role's row of the **Cloud roles** table, disconnects an AWS role from Claude Tag once you confirm with **Remove role**. Within about a minute Claude stops using the role, in threads already running and in new ones alike, and the connection leaves its bundle. Removal doesn't invalidate credentials issued at an earlier sign-in. AWS keeps honoring them until they expire, which happens within 1 hour.